Forwarding Agent Proxy settings to on-demand runners is the job of your `spawn-runner` hook in a Claude Code self-hosted environment, a public beta on Team and Enterprise plans. The orchestrator hands the hook environment variables, and the hook has to set them on every runner it launches. `SELF_HOSTED_RUNNER_NO_AGENT_PROXY_SESSION_TOKENS` carries the direct-registration setting, off unless you pass `--no-agent-proxy-session-tokens`. `SELF_HOSTED_RUNNER_AGENT_PROXY_URL` carries the proxy address from `--agent-proxy-url`, which wins over the same variable in the orchestrator's own environment. The orchestrator exits during start if that URL is unusable.

```bash
claude self-hosted-runner orchestrator --hooks-dir ./hooks \
  --agent-proxy-url https://proxy.example.com --no-agent-proxy-session-tokens
```